An agricultural co-op generates season-end crop reports with `claude-opus-5-6`, and the agronomists want a log line for each report: how long it is, and whether it finished or ran out of room.

Two fields of the Claude Messages API response answer this. `usage.output_tokens` counts the tokens generated, and `stop_reason` says why generation ended. A Python `match` separates three outcomes:

```python
response = client.beta.messages.create(
    model="claude-opus-5-6",
    messages=[{"role": "user", "content": prompt}],
    max_tokens=20000,
)
count = response.usage.output_tokens

match response.stop_reason:
    case "model_context_window_exceeded":
        print(f"{count} tokens, context limit reached")
    case "max_tokens":
        print(f"{count} tokens, requested amount generated")
    case _:
        print(f"{count} tokens, natural completion")
```

The first case means the model's context window filled up, and the second means exactly the requested count was produced. The default case treats every other value as a natural finish. Requests that enable Resumable Messages (beta) handle the first two values through that feature's own steps.